**Q: I need every medication out of a batch of notes. Can one clinical-note-extract field just hold the whole set of drugs?**

The rule in Anthropic's clinical-note-extract skill (anthropics/healthcare repository) is that one schema field holds one value. For a request such as "all medications," the skill lays out two passes. First, extract the list as free text. Then build a per-item schema from that list and re-run the extraction with it, so that each item gets a field of its own. The same approach applies to similar requests that ask for a list of things rather than a single variable.